Six responses to a received cease-and-desist letter are laid out for counsel under the letters A to F: comply quickly, negotiate, respond firmly, ignore and preserve, pre-empt (DJ), and file to cancel or invalidate. One is recommended in this form:

```markdown
**Recommendation:** [A/B/C/D/E/F] — [two sentences why] — `[SME VERIFY: counsel to confirm before executing]`
```

Ahead of the options sit the assertion, rights validity, legal basis cited, plausibility assessment and the recipient's exposure; deadlines and immediate actions follow. This layout is the "C&D Received — Triage" template of `/ip-legal:cease-desist`, a skill in Anthropic's claude-for-legal ip-legal plugin.